# Four Platforms for the Anthropic Terraform Provider

The Anthropic Terraform provider (`anthropics/anthropic`, in public beta) manages Anthropic organization resources and Claude Managed Agents resources as code. Its `platform` argument decides where those resources are managed, and it accepts four values. The default is `anthropic`. The value `aws` selects Claude Platform on AWS, `google_cloud` selects Claude Models on Google Cloud (Anthropic managed), and `bedrock` selects Amazon Bedrock.

On the default platform, the block must set `organization_id`, the UUID of the organization to manage. The Claude Console settings show it, and so does `ant auth status`. If the credentials belong to a different organization, the provider stops, unless the value is `unchecked`, which skips the check. No other platform allows `organization_id`.

The `aws` and `google_cloud` platforms use your cloud credentials and need the `wrkspc_...` ID of an existing workspace in `workspace_id`. An AWS block must also set `aws_region` and `aws_account_id`. A Google Cloud block must set `google_cloud_project`, and it may set `google_cloud_location`, which defaults to `global`.

```terraform
provider "anthropic" {
  platform             = "google_cloud"
  google_cloud_project = "my-project"
  workspace_id         = "wrkspc_01..."
}
```

The `bedrock` platform manages Claude Managed Agents on Amazon Bedrock. Like `aws`, it requires `aws_region` and `aws_account_id`. Its resource set is separate from that of the other platforms: only `anthropic_beta_bedrock_agent`, `anthropic_beta_bedrock_memory_store`, `anthropic_beta_bedrock_memory`, and their data sources are available there, and none of them is available on any other platform.